Finishing a Messages API request does not remove a file that the request cited by `file_id`. The stored copy stays with Anthropic until someone explicitly deletes it or its configured expiration arrives. A developer who no longer needs an uploaded spreadsheet can call the delete operation, which is free, or let a configured expiration take effect. This retention behavior belongs to the Files API on Claude Platform, which is not eligible for zero data retention (ZDR).